An admin deploying Claude for Excel, PowerPoint, Word or Outlook on a third-party platform can give all users one list of remote MCP servers or give different users different lists. A shared list belongs in the add-in manifest, where the manifest URL carries the JSON in URL-encoded form after `#`. A per-user list is returned from a bootstrap endpoint, which serves configuration to the add-in. Either way the list is a JSON array, one entry per server, under the key `mcp_servers`:

```json
[
  { "url": "https://docs.example.com/mcp", "label": "Public docs", "discover": false }
]
```